**For a virtual share source in the Zoom Video SDK on Windows, both versions of the frame-sending call take a rotation argument, don't they?**

They don't. In the Windows API reference of the partner-built Zoom plugin (anthropics/knowledge-work-plugins), `IZoomVideoSDKShareSender::sendShareFrame` with a single frame buffer takes only width, height and `frameLength`. The overload with separate Y, U and V buffers adds rotation. You receive the sender by implementing `IZoomVideoSDKShareSource`, the virtual share source interface, whose two callbacks are `onShareSendStarted(IZoomVideoSDKShareSender* pSender)` and `onShareSendStopped()`.

```cpp
class IZoomVideoSDKShareSource {
public:
    virtual void onShareSendStarted(IZoomVideoSDKShareSender* pSender) = 0;
    virtual void onShareSendStopped() = 0;
};

class IZoomVideoSDKShareSender {
public:
    virtual ZoomVideoSDKErrors sendShareFrame(char* frameBuffer,
                                             int width, int height,
                                             int frameLength) = 0;
    virtual ZoomVideoSDKErrors sendShareFrame(char* yBuffer, char* uBuffer, char* vBuffer,
                                             int width, int height,
                                             int frameLength,
                                             int rotation) = 0;
};
```